**Q: A coworker told me Claude is text-only and can't show anything visual. I'd love a chart of my quarterly numbers while I chat. Am I out of luck?**

Your coworker is only partly right. It's true that Claude doesn't generate photos or illustrations the way an image-generation tool does. Charts are a different matter: Claude can build diagrams, charts, and interactive visuals directly in your conversation, so a chart of your quarterly numbers is the kind of thing you can ask for.

Keep the availability in mind. The feature is in beta on Claude web and desktop. The visuals are generated using HTML and SVG, and you can have Claude adjust the chart as you go.